**What Allow members to export their own data exposes**

The **Allow members to export their own data** toggle, in a claude.ai Team or Enterprise workspace's **Organization settings > Data and privacy** page, lets members export their own conversations, which they need for importing into Claude Desktop on third-party (3P). Turning it on does not expose one member's data to another. Each member can download only their own history.